A 🔴 rating goes to a gap where two conditions meet: the flagged contract term concerns training-on-data or liability, and the AI vendor has not passed the commitment down to its underlying providers at all. A 🟡 rating covers either a less sensitive term or a commitment that is only partly passed down. These two severity markers close the flow-down test that the `vendor-ai-review` skill, in Anthropic's claude-for-legal GitHub repository, applies to stacked-vendor terms.